Handling a Claude streaming refusal, meaning a stream that a safety classifier stopped, begins with a check of the stop reason once the stream ends. If the stop reason is a refusal, the app takes two actions. It replaces the partial text with a message for the user, and it removes the declined turn from the conversation history.